**No inbound ports for steering Claude Code from a phone**

A developer who wants to reach a local Claude Code session from a phone or another browser might expect the computer to need an open port. It doesn't. The local session initiates its own traffic as outbound HTTPS, registering with the Anthropic API and then polling it for work. When the phone or browser joins, its messages and the session's messages are routed by the server across a streaming connection. This outbound-only design is how Remote Control works.